A tester on a school scheduling product answers the agent's consent prompt with yes, changes her mind, and sends no. Both calls return 200, so the app displays "declined". The display is wrong.

The prompt is an MCP elicitation in a Managed Agents session on Amazon Bedrock (beta), answered with `user.mcp_elicitation_response` events through Send Events (`POST /anthropic/v1/sessions/{session_id}/events`). The service applies only the first answer, so her later `decline` had no effect. A 200 response does not show that an answer was applied. On a session that accepts events, a repeated answer gets a 200 response, and an answer sent after the call has ended gets one as well.

The app should stop treating the status code as confirmation. The applied answer appears in the session's event list, in an event that carries the same `mcp_elicitation_id`.